A post that says "was X, now Y" needs a real earlier price behind it. On Shopify, that backing is the `compare_at_price` field, and the claim is permitted only if the field is present and genuinely exceeds what the product costs now. Without both, Claude leaves the markdown wording out. Anthropic placed this condition in the gotchas file of the social-content-engine skill, which is part of its small-business plugin.